The protection offered by customer-managed encryption keys (CMEK), Anthropic's feature for wrapping its data keys with a key from your own key management service, depends on when data was written. Anything written after your key takes effect is covered by it. Chats, files, and sessions that already existed at that point keep their original protection under Anthropic's key, and Anthropic does not re-encrypt them with yours.